**Password, key and license problems in the Zoom Meeting SDK**

After 6 failed attempts, web login is locked and support has to be contacted to reactivate it; the Zoom Meeting SDK code for this is 1019. A wrong user password has the code 1002. On the app side, an invalid SDK key or secret makes SDK authentication fail with code 3023, and the credentials are what to check. An account that does not support using the SDK points to its license type as the thing to verify, under code 3024. The Zoom plugin in anthropics/knowledge-work-plugins describes these in its Windows troubleshooting guide (v6.7.2.26830).